**`active` and `tab_id` in a browser toolset driver**

The `active` flag in a driver's tab report must be set on exactly one tab and must be true to the browser's real state, and every member that accepts `tab_id` must honor it. The reason lies in `confirm`, the approval hook that the Anthropic Python SDK runs before each browser toolset call: it is shown the tab URL from the driver's last report, not a value read from the browser. Following `new_tab`, the call fails unless the new tab is the only active one.